**Q: At my last job our Claude Team plan had an invite link ready to go. Now I administer Claude Enterprise and there's none. Was the feature removed?**

It still exists, but availability depends on plan and sign-in setup:

- **Team:** new organizations have invite links turned on by default.
- **Enterprise without single sign-on (SSO):** links start turned off. An admin can enable them in Organization settings > Organization and access.
- **Organizations with SSO:** invite links aren't available, because member provisioning is managed through your Identity Provider, the system that handles your company's logins.

Check whether your organization uses SSO. If it doesn't, you can switch the link on. If it does, add people through the Identity Provider.